# Glossary: four identifiers used around Claude Enterprise connectors

Several IDs appear when a Compliance Access Key with `read:compliance_org_data` reads the Admin API's Connectors API, which it may do while the Compliance API is on. That API is a Claude Enterprise beta, is closed to organizations with HIPAA readiness enabled, and requires `anthropic-beta: ce-connectors-2026-09-16` on each request.

**`{connector_id}`** is the `id` of one of the organization's connectors. It fills the path of `GET /v1/organizations/connectors/{connector_id}` and of `GET /v1/organizations/connectors/{connector_id}/rbac_roles`, the endpoint that reports what each custom role allows on that connector.

**`{directory_connector_id}`** is the `directory_connector.id` found on a connector request or a block. A block marks a connector that the organization has barred from member requests. List blocks with `GET /v1/organizations/connector_request_blocks` and read one with `GET /v1/organizations/connector_request_blocks/{directory_connector_id}`. Request paths use the same placeholder, and neither kind of path takes a connector's `id`.

**`mcp_server_id`**, on the Activity Feed's `admin_connector_request_resolved` activity, points to the directory connector that the request concerned. It is not a connector's `id`. When the decision was made in claude.ai, the value can be an older identifier. The activity also gives no sign that a block changed: setting a block is logged with `decision` `dismissed`, and removing one on its own is logged as `approved` with `resolved_count` `0`.

**`organization_id`** is a query parameter, shared with the Plugins API, that selects the single organization a call reads. Supply a linked organization's UUID or its `org_`-prefixed ID. It's mandatory for a key that has no organization of its own. A key covering the parent organization falls back, when the parameter is absent, to the linked organization it was created in. A key restricted to one organization can read only that one.